**Q: We use Claude Code through Microsoft Foundry, and our network doesn't allow `api.anthropic.com`. WebFetch fails every time. Why would it need Anthropic's domain if we're not on the Claude API?**

The WebFetch tool runs a domain safety check no matter which model provider you use. Before fetching a URL, it sends the hostname to `api.anthropic.com` for comparison with Anthropic's safety blocklist. When the network blocks that domain, WebFetch requests fail until you do one of two things: allowlist `api.anthropic.com`, or skip the check in settings:

```json
{
  "skipWebFetchPreflight": true
}
```

`CLAUDE_CODE_DISABLE_NONESSENTIAL_TRAFFIC` won't help, because it doesn't affect this check. Skipping means WebFetch attempts any URL without consulting the blocklist, so add `WebFetch` permission rules if you need to restrict domains.